**If Sealed Safety Data is in my own bucket, I can open it, right?**

*We're setting up Enterprise Frontier Safeguards on Claude Platform on AWS, and I figured our analysts could read the prompts from there.*

They can't. In Enterprise Frontier Safeguards (EFS, in beta), Sealed Safety Data consists of prompts, responses, and model reasoning, all encrypted in Anthropic's format. The workspace's **Sealed Safety Data storage** setting controls where Anthropic sends that data, but pointing it at a bucket you own doesn't make the contents readable to your team.

The material meant for your analysts is handled by a different setting, **Safety Case and Transcript storage**, which determines where Transcripts and Safety Cases go. Select your bucket under both settings.